**Old API keys and workspaces: do they show up after signing up for Claude Platform on AWS?**

They don't. Sign-up gives you a new Anthropic organization, and three things stay behind in your first-party one: API keys, workspaces, and Claude Console settings.

That leaves you with two jobs. First, create your workspaces again inside the new organization. Second, change each application so that it uses Claude Platform on AWS authentication, which means AWS credentials or an API key generated in the AWS Console. List the workspaces and Console settings you depend on today so you know what to rebuild.